**When sending an event to a Managed Agents session fails, I retry on every error until it works. That's the safe choice, right?**

No, some answers never change. The TypeScript reference loop for Claude Managed Agents (beta) sends like this, where `sessions` is the client's `beta.sessions` and `signal` is an `AbortSignal`:

```typescript
await sessions.events.send(session.id, { events: [event] }, { signal });
```

It then sorts `Anthropic.APIError` failures by status:

- **401 or 403:** throw the error.
- **5xx, 408, 409, 429 or no status:** wait 10 seconds and send again. A missing status counts as 500 (`error.status ?? 500`).
- **Any other status below 500:** log it and drop the event, because repeating the request can't change that answer. An archived session is one example.

Errors that aren't `Anthropic.APIError`, and any error after the signal aborts, are rethrown.